**Picking a video quality in the Zoom Video SDK for Web**

For most cases, 360p is the quality that the Zoom plugin's reference in anthropics/knowledge-work-plugins recommends, and its numeric value is 2. Below it sit `Video_90P` (0) and `Video_180P` (1), and above it are `Video_720P` (3) and `Video_1080P` (4). These names, along with `Video_360P`, belong to the `VideoQuality` enum that the Zoom Video SDK for Web exports from `@zoom/videosdk`.

```javascript
import { VideoQuality } from '@zoom/videosdk';

const videoElement = await stream.attachVideo(userId, VideoQuality.Video_360P);
```